**We're on PingFederate and it refuses the `offline_access` scope when people sign in to Claude Desktop on 3P with Workforce Identity. Is there a way around it, and what does it cost us?**

Yes. Set the `omitOfflineAccess` field of `inferenceVertexWorkforceOidc` to `true` in your configuration for Google Cloud's Agent Platform (formerly Vertex AI). That field is meant for identity providers that reject `offline_access` on the app's client, and a PingFederate public client without the Refresh Token grant type enabled is one such case.

The cost is more sign-in prompts. The scope exists so that the identity provider returns a refresh token, and with no refresh token Claude Desktop can't renew silently. Your users will be asked to sign in again every time the provider's ID token expires, which is typically about once an hour.